Three teams at Kenji's company let Claude work with files through the Claude Messages API, and each adopted a different tool version. Kenji is writing one shared configuration helper and needs to know which settings he can expose for all three teams.

The text editor tools `text_editor_20250124`, `text_editor_20250429` and `text_editor_20250728` share five optional fields: `allowed_callers`, `cache_control`, `defer_loading` (a boolean), `input_examples` (an array of maps) and `strict` (a boolean). His helper can offer these five for any of the versions and omit whichever a team leaves unset.

```json
{
  "type": "text_editor_20250429",
  "name": "str_replace_based_edit_tool",
  "defer_loading": false,
  "strict": true
}
```

Two things stay version-specific. The `name` is `"str_replace_editor"` for `text_editor_20250124` and `"str_replace_based_edit_tool"` for the other two, and only `text_editor_20250728` lists `max_characters`.